A recipe-planning kiosk in a grocery store loses Wi-Fi for a minute while its Claude Managed Agents session keeps working on a weekly menu. The developer's Java service reconnects and must avoid handling the same event twice.

The Java SDK pattern for rejoining a Managed Agents session has two phases. First, with the SSE (server-sent events) stream already open, list the session's past events through `client.beta().sessions().events().list(session.id()).autoPager()` and record each event's `id` in a set. Second, tail the live events from `client.beta().sessions().events().streamStreaming(session.id())`, skipping any whose `id` is already recorded. Iterating the stream directly needs Java SDK 3.3.0 or later.

Reconnecting does not clear pending decisions. Tool calls paused for approval still need an answer, including an `ask` in the history that has no confirmation and no result.